**`CLAUDE_CODE_DISABLE_MCP_TASKS`**

`CLAUDE_CODE_DISABLE_MCP_TASKS=1` turns off MCP tasks in Claude Code. An MCP task is a tool call that an MCP server runs as a task; in the terminal, Claude Code moves it to the background right away and tells Claude the result when it finishes. Claude Code 2.1.319 (November 6, 2026) changed MCP tasks to work in the terminal without feature-flag fetching, which covers Bedrock, Vertex, Foundry, LLM gateways and sessions with `DISABLE_TELEMETRY`.

```bash
CLAUDE_CODE_DISABLE_MCP_TASKS=1 claude
```